What happens to a deployed C# application on the day a new Claude API version comes out? As far as the API version of its requests goes, nothing changes. The application goes on using the API version that was current when its client library's major version came out, and that lasts until someone upgrades to a new major version. The behavior comes from the Anthropic C# SDK's rule of linking the API version to the major version of the `Anthropic` package.